**Q: Drawing an architecture diagram for a Claude Managed Agents session with async tools enabled. Do I draw an arrow straight from the agent to its tools?**

A: No, put a box labeled "script" between them. In a session with async tools (beta), the agent can't call its tools directly. It writes short scripts, Anthropic's servers run those scripts, and the scripts make the tool calls.

The same path applies to all three kinds of tool: built-in tools, MCP tools and custom tools. None of them gets a direct arrow from the agent, and calls to any of them can run while the agent continues with other work or replies to messages.

For the return direction, draw the tool's result going back to the script that made the call, then the script's output going to the agent.